A backend developer has just moved to a different team and been handed a bug in a service she has never opened. She expects to lose the afternoon clicking through folders and pasting fragments into a chat window to work out what connects to what.

Anthropic describes how its own engineers handle this with Claude Code. By Anthropic's account, Claude Code is their first stop for any development task, whether a bug fix, a new feature or an analysis. Engineers who rotate onto new teams or land in unfamiliar code use it to learn quickly which files need modification and what changes are required. Anthropic says this removes hours of manual navigation, along with the tedious step of copying snippets into Claude.ai to give it context.